`predecessor_missing` shows up in a preserved-thinking diff when a harness has taken thinking blocks out of the middle of a Claude API conversation. A model switch is one trigger: the harness strips the blocks, or rebuilds the history from what each model was shown. The diff lists the blocks as removed. The loss is permanent, so the reasoning is unavailable even after the conversation goes back to the model that produced it. The fix is to stop stripping.